**Q: To update my Claude Code mod's transcript row I just call `$.ui.place` again with the same id, right? It should add a fresh row with the new text.**

That call adds nothing. A row is a line that a mod puts in the terminal transcript with `$.ui.place`, available from Claude Code v2.1.314. While the first row is still in the transcript, a second call with the same `id` creates no new row and resolves with the existing row's `requestId`:

```javascript
await $.ui.place({ id: 'build-status' })
// Adds no row while the first one is still there
const again = await $.ui.place({ id: 'build-status' })
```

To change what the row shows, redraw the row. If you want a separate second row, give it a different `id`, because each row your mod has in the transcript needs its own.